Two colleagues at a biotech company disagree about scope. One wants only a look at what has already been tried for their compound, while the other wants a complete draft plan for a trial.

Both can use the clinical-trial-protocol-skill from Anthropic's anthropics/healthcare repository. The skill starts from an intervention idea, meaning a device or a drug, and offers two modes. Research Only Mode runs Steps 0-1: collecting information about the intervention and researching similar protocols. Full Protocol Mode runs Steps 0-5, which include those same two steps and continue through writing the protocol sections and producing the final file.

The user selects the mode from the main menu after invoking the skill. The first colleague would pick "Research Only", which later offers the option to continue with full protocol generation or exit. The second would pick "Full Protocol".